# Configuration review: adding a third MCP server to a release-notes agent

**Proposed change.** A team's Claude API agent drafts release notes with four tools of its own. The change attaches another MCP server through the MCP connector, with all of its tool definitions loaded.

**Comment 1: the catalog is billed on every turn.** Each definition attached to a request is input on each turn, whether or not it gets called, and a few MCP servers bring the count into the hundreds. Anthropic measured this on an earlier model with an issue-triage agent: the run cost climbed from $0.55 to $1.02 as the fully loaded catalog reached 502 tools. With the extras deferred behind tool search, it stayed at $0.56. Accuracy fell in the same range both ways, with no wrong tool called.

**Comment 2: defer the server's toolset.** Set this on the MCP connector:

```text
default_config: {defer_loading: true}
```

Deferred definitions load only when needed. On the same earlier model, this setting on a public GitHub MCP server lowered the run cost with accuracy unchanged.

**Comment 3: include a tool search tool.** In that GitHub test, when the toolset was deferred and the request had no tool search tool, not one run called the server's tools.

**Comment 4: leave the core tools loaded.** The 3 to 5 most used tools should not be marked `defer_loading`, so that Claude can call them without a search first. The agent's own four tools fit that range if they are the ones it calls most.

**Comment 5: verify the net effect.** Trimming levers affect the prompt cache and one another. The cache matches a byte-exact prefix that begins with the tools, so compare total run cost before and after, and run cache diagnostics to confirm that the cached prefix is still being read.